A developer who supplies Claude with a set of product briefs may want a summary containing nothing from beyond them. The way to ask is direct: tell Claude in the prompt that the provided documents are the only information it should use and that its general knowledge is off limits. Among the advanced techniques against hallucinations (wrong or context-contradicting text), this one is called external knowledge restriction. Errors remain possible afterward, and high-stakes decisions need validated facts.